**A support bot that stopped using lists**

After a move to Claude Fable 5.1, a support chat assistant may present many-sided answers as unbroken paragraphs. Claude Fable 5.1 already uses less bold and fewer headers, lists and quotation marks than earlier models, so an old anti-formatting rule in the prompt should be deleted or swapped for this one:

```text
Use lists and bullet points when asked to, or when the content is multifaceted enough that they help with clarity. If the person explicitly requests minimal formatting, always format your responses without bullet points, headers, lists, or bold emphasis, as requested. In conversational, personal, or emotional exchanges, keep to plain prose.
```

The replacement states when structure is appropriate instead of discouraging it everywhere.